The Readiness page in the Claude for Government tenant admin portal lays out organization checks according to how many active organizations the tenant has. With a single active organization, the checks from that organization's own Readiness page appear in the same list as the tenant-level checks. With more than one, a card lists each organization either as **Ready** or with the step that blocks it.